**Can new vendors get a first-pass review automatically each morning, even with my laptop shut?**

Automatically, yes, but not with the laptop off or asleep. For a scheduled task to use a folder on your computer, the computer must stay on and awake with the Claude desktop app open. To set it up in Claude Cowork, give Claude access to your whole Vendors folder so it sees each vendor you add. Then open Scheduled in the sidebar, or ask Claude:

```
Set up a scheduled task for weekdays at 9am: check Vendors for any new risk-review folder, run /vendor-risk against the docs inside, and write the scored memo and mitigation list to that folder.
```

Here `/vendor-risk` is a custom skill you saved earlier from your own vendor review.